One lookup in Hana's Terraform configuration needs an extra beta header value, and she worries that supplying it will push out the values that are already being sent.

It will not. The `anthropic_beta_bedrock_agent` data source, which retrieves a Managed Agents agent on Amazon Bedrock in the public beta Anthropic Terraform provider, takes an optional `betas` argument, a List of String. Its values go in the `anthropic-beta` header in addition to two other sets. The first is `managed-agents-2026-04-01`, which is always sent. The second is whatever the provider's own `betas` setting holds.

```hcl
data "anthropic_beta_bedrock_agent" "trial" {
  agent_id = var.agent_id
  betas    = var.extra_betas
}
```

Hana therefore lists only her extra values in `var.extra_betas`. She has no need to add `managed-agents-2026-04-01` herself, since it travels with the request whether or not `betas` is set.